A value can be missing from every CI log and pull-request comment and still be recorded in Terraform state. That happens when the value is marked as sensitive in a configuration for the beta Anthropic Terraform provider: the marking hides it from plan output and does not remove it from state. An unmarked value is visible in both places, because Terraform saves what you configure as plain text in state and prints the same values in plans. Only write-only arguments, which include vault credential secrets, stay out of both.